A range of 20-50 emails is what Anthropic's email-agent demo treats as a reasonable amount of output when its agent shows email results. Those results are meant to carry metadata such as the date, the sender and any attachments, to set subjects and senders in bold, and to be written in markdown so they are easy to read. These rules come from the output formatting guidelines of the demo's `CLAUDE.MD`, the "Email Agent Subagent Selection Guide" in the anthropics/claude-agent-sdk-demos repository on GitHub.